**House rules for authors of custom Agent Skills**

An Agent Skill is a reusable, filesystem-based module made of instructions and metadata, with scripts, templates or other resources added when useful. Custom Skills are the ones a team writes itself to capture domain expertise and organizational knowledge. These rules apply to Skills written for supported models such as `claude-opus-5-6`.

**Rule 1: Treat the frontmatter as the part that is always visible.** The YAML frontmatter is discovery information. Claude loads it at startup and includes it in the system prompt. Before a Skill is triggered, its name and description are the only parts in context.

**Rule 2: Give the description two jobs.** Claude compares the request with the `description` to determine whether to trigger the Skill. The field therefore has to say what the Skill does and also when to use it. This example does both:

```yaml
---
name: pdf-processing
description: Extract text and tables from PDF files, fill forms, merge documents. Use when working with PDF files or when the user mentions PDFs, forms, or document extraction.
---
```

The first sentence lists capabilities. The second, beginning "Use when", names the situations that call for them.

**Rule 3: Don't ration Skills to save context.** Since idle Skills cost only a name and a description, many can be installed without a context penalty.

**Rule 4: Pick a delivery route.** A custom Skill can be created in Claude Code, uploaded through the Skills API, or added in claude.ai settings.

**Rule 5: Expect automatic use.** After a custom Skill is available in the environment, it works the same way as Anthropic's pre-built Skills and is used automatically when relevant to the request.